A developer is making a booking bot for a hair salon with three tools: check availability, reserve a slot and send a confirmation. Having heard that Claude can look up tools on demand, he asks whether to set that up from day one.

The feature he heard about is the Claude API's tool search tool, which lets Claude work with hundreds or thousands of tools by loading definitions only when needed. His bot is better served by standard tool calling, with no search step. Standard calling is the better fit when there are fewer than 10 tools, when every tool is used in every request, or when the definitions are small, meaning less than 100 tokens in total.

Three tools is well under the threshold of 10. He sends the three definitions in `tools` and leaves out both the search tool and `defer_loading`.